**How long does an out-of-band change to Claude Tag settings survive under Terraform?**

During an on-call shift I changed Claude's instructions for our Slack channel without touching the repo. Will Terraform adopt my version?

**Answer:** Expect it to last only until the next `terraform apply`. Terraform reverts manual edits: an apply undoes most changes made outside Terraform to the Claude Tag settings it manages. A resource such as `anthropic_beta_claude_tag_slack_channel` declares the complete settings of one channel.

To keep your new wording, copy it into `instructions` in the resource's `settings` before anyone applies again. If such edits keep happening, Claude Tag read-only mode stops most of them in advance. All of this concerns the Claude Tag API, a beta available to Claude Enterprise organizations only.